The mockup for a no-code chatbot builder aimed at hair salons shows a trash bin with two buttons, "Restore" and "Delete forever". The developer now has to wire both to the agents that each salon has created.

Neither button maps to an agent method in Claude Managed Agents (beta). Agents have no `delete`. The only removal method is `archive`, which is `client.beta.agents.archive` in Python and TypeScript and `client.Beta.Agents.Archive` in Go. Archiving is permanent, and there is no unarchive. The agent becomes read-only, and new sessions cannot reference it, although existing sessions continue.

The honest design is a single "Archive" action with a warning that it cannot be undone. A restorable bin would have to be a flag in the builder's own database that hides the agent without archiving it. Session Threads share the same method gap: `sessions.threads.archive` exists, and a thread `delete` does not.